Among Claude models, Claude Haiku 5.5 is the suggested starting point when an application needs the lowest latency and price. Its example use cases cover real-time applications, high-volume intelligent processing, and subagent tasks. They also include cost-sensitive deployments that need strong reasoning, so the recommendation on Claude Platform extends to work where reasoning quality matters alongside a tight budget.